# Troubleshooting Guide: Zoom Meeting SDK Custom UI Mode on Windows

Custom UI mode is the Zoom Meeting SDK option in which a Windows app supplies its own meeting window. The four symptoms below are explained by the Custom UI architecture notes in the partner-built Zoom plugin for Claude.

**Zoom's default meeting window appears.** The SDK shows its own window whenever the Custom UI flag was not set at initialization. Put this line on the `InitParam` before `InitSDK(initParam)` runs:

```cpp
initParam.obConfigOpts.optionalFeatures = ENABLE_CUSTOMIZED_UI_FLAG;
```

Expect the opposite behavior afterwards: the SDK then creates no UI, and the app must provide all of it.

**`HasLicense()` returns something other than `SDKERR_SUCCESS`.** The official SDK demo aborts when this `ICustomizedUIMgr` check fails. According to the Zoom plugin, modern SDK licenses may include Custom UI by default, so an app can safely log a warning and continue. A license that is truly missing will show up as errors from real API calls.

**Clicks on video are ignored.** Video is rendered in an SDK-owned child window whose WndProc intercepts input, so the parent window's WndProc never sees mouse or keyboard events over the video. Handle actions such as clicking a participant to select them in the `onWindowMsgNotification` callback.

**Ghost frames follow a window move during screen sharing.** Shared content lives in its own SDK child HWND, made by `CreateShareRender()`, with a separate D3D surface. When the parent moves, this child moves too, but the swap chain may lag in updating its DWM (Desktop Window Manager) surface coordinates, producing "ghost frame" or "stale composition" artifacts. The share surface requires `HandleWindowsMoveMsg()` for DWM resync; calling it makes the SDK re-present at the new coordinates.